Leo handles chargebacks for a marketing agency. He has pulled a Claude project's labels into a JSON file and wants to turn them into spreadsheet columns, but he isn't sure which side of each pair is the heading and which is the cell.

The data came from Get Project Tags in the Claude Admin API, a beta for eligible Claude Enterprise organizations, which returns a `BetaProjectTags` object. Inside its `tags` map, every name is the `key` of a tag key, and every value is what this project has for that key. In this fragment, `foo` is a tag key's `key` and `string` is the project's value for it:

```json
"tags": {
  "foo": "string"
}
```

Leo can therefore use the names as column headings and the values as that project's row.